**`**client.open_telemetry` when adding a conversation ID**

`client.open_telemetry` holds the OpenTelemetry settings of an Anthropic Python SDK client, and unpacking it with `**` carries them into a new value. You need that with `with_options()`, which returns a copy of the client and replaces the whole `open_telemetry` option. Below, the copy keeps content mode and gains `conversation_id`, an ID that links calls into one conversation. Keep personal data and secrets out of that ID.

```python
from anthropic import Anthropic

client = Anthropic(open_telemetry={"traces": {"content_mode": "content"}})

message = client.with_options(
    open_telemetry={**client.open_telemetry, "conversation_id": "conv_42"}
).messages.create(
    model="claude-opus-5-6",
    max_tokens=1024,
    messages=[{"role": "user", "content": "Hello, Claude"}],
)
```